Lena builds a print shop's job-scheduling tool, which runs on each workstation. When Claude books a job, she wants the operator asked which paper stock to use. In testing, the first booking after launching the app returned an error, and she suspected her code.

Her tool is a local (`stdio`) server in `managedMcpServers`, the MCP servers an organization deploys in Claude Desktop on 3P. In Claude Desktop 20.12914.0 or later, such a server can ask the user a question with a form while Claude is calling one of its tools.

The error she saw is expected. The first such call after the app starts still fails, and Claude is told to make the call again. After that call, each task, chat, and Code session using the server starts its own process, so her program runs more than once on the workstation.